**`sandbox` in Claude apps gateway managed policies**

`sandbox` is a block that doesn't merge across Claude apps gateway policies. In the `managed` block of `gateway.yaml`, the `match: {}` catch-all acts as the base for every other policy. When one of those other policies sets its own `sandbox` block, that block replaces the catch-all's `sandbox` outright. The administrator therefore has to copy the rest of the catch-all's `sandbox` block into the specific policy.